**`POST /v1/organizations/external_storage` with `user_profile_id`**

`POST /v1/organizations/external_storage` is the Claude Platform Admin API call that registers a customer's bucket for Enterprise Frontier Safeguards (EFS). Set `user_profile_id` to the customer's user profile ID. The SDK spelling is `userProfileId` in Java, `userProfileID` in PHP, and `UserProfileID` in C# and Go. In Python:

```python
storage = anthropic.Anthropic().beta.organization.external_storage.create(
    display_name="Example Co retention",
    user_profile_id="uprof_011CZkZCu8hGbp5mYRQgUmz9",
    provider_config={
        "type": "aws",
        "account_id": "444455556666",
        "bucket_name": "exampleco-claude-retention",
        "region": "us-east-1",
    },
)
```

For Google Cloud Storage, send the same request with a `gcp` `provider_config` in place of this `aws` one.